**How to prepare a Claude Enterprise organization for role-based permissions**

Complete these steps before you create custom roles or migrate members in a Claude Enterprise organization.

1. **Confirm your own access.** You need to be an Owner or Primary Owner, or hold a custom role with Identity & Access set to Manage. That custom role does not cover every step. Enabling features at the organization level takes the Owner role, and changing a member's role takes User Management set to Manage.

2. **Back up the member list.** Open Organization settings > Members and export the current members as a CSV before changing anything. If the migration goes wrong, this file is your reference for restoring access.

3. **Audit what exists today.** The audit is the first step of the setup itself. In Organization settings > Capabilities, review which features are enabled and which are disabled for the organization. In Organization settings > Members, review the list and write down each person's built-in role: User, Admin, or Owner.

4. **Choose how groups will be created.** You can build groups by hand in Claude, sync them from your identity provider (IdP) through SCIM, or run both methods at the same time. To use IdP groups from Okta, Entra ID, or another provider, make sure that SCIM directory sync is configured.

5. **Add the connectors that roles should govern.** Connector permissions in a custom role apply only to connectors that are already in place. An Owner or Primary Owner must have added each one under Organization settings > Connectors and connected it with admin credentials. A connector that has not been through both actions is outside the reach of role-level connector permissions.

With the audit notes in hand, decide which teams or functions need each capability, and define your custom roles from that list.